Until now, only employees of a wind-farm operator could log in with Claude to its turbine-inspection log. The company plans to sell the log to other operators, whose technicians would register while adding its connector in Claude.

For sign-up from a connector (signing in with Claude, in beta), the developer checks **Who can link** on the OAuth app's **Settings** tab in the Claude Console. This app shows **Limited to your organization**, so the step is to open it to other people. That change has a cost: organization members who aren't test users can be stopped from signing in until Anthropic approves the app. The company's own inspectors may be affected during that wait. Had the setting read **Test users only**, the step would be to add test users.